**How to review and remove a departed member's plugins in Claude Enterprise**

Plugins live in marketplaces, containers that each have an owner and a source. Besides the marketplaces that the organization owns, a member may have personal ones. A plugin in a personal marketplace shows `owner.type` of `user` in the Plugins API.

When a member is removed from the organization, their plugins are not removed with them. They remain in the inventory, listed under that member's `user_id`. They can even outlast deletion of the account, so deleting the account is not a dependable cleanup step. Use the API instead.

1. **Find the plugins.** List them with `GET /v1/organizations/plugins` and the `owner_user_id` filter, which still matches a member who has left. The `read:plugins` scope covers this.
2. **Review them.** Read each plugin's details, and download files with `GET /v1/organizations/plugins/{plugin_id}/versions/{version}/content`. `GET /v1/organizations/plugins/{plugin_id}/shares` shows who the member shared it with. Shares say who can use a member-owned plugin, and they are read-only in the API because only the member manages them, in claude.ai.
3. **Check the source.** Deletion works only if the plugin's marketplace is `manual`, meaning that plugins were uploaded and not synchronized from Git.
4. **Delete.** Call `DELETE /v1/organizations/plugins/{plugin_id}` with a `write:plugins` key.

Replacing the content is not an option for these plugins: uploading a version or choosing the served version of a member-owned plugin returns `403`. Organization-owned plugins (`owner.type` of `organization`) differ. Installation settings control who uses them, and the API manages them, apart from uploads and deletes in a Git-synchronized marketplace.